**Q: Quick check: the cash flow history in initiating-coverage starts from net income and shows stock comp as its own line, correct?**

Correct on both points. The "Historical Cash Flow" sheet in Task 2 (Financial Modeling) of Anthropic's initiating-coverage skill starts operating activities from net income and lists stock-based compensation as a line item. The operating part also includes depreciation and amortization, working capital changes (receivables, inventory, payables) and cash from operations. Investing activities cover CapEx and acquisitions. Financing activities cover debt issuance and repayment, equity and dividends. The sheet closes with the net change in cash and the beginning and ending cash balances. The skill is in the equity-research plugin of the anthropics/financial-services repository.